**Code review: tool execution in the Claude Cookbook tool evaluation notebook**

The code under review is the part of the Python function `agent_loop` in the "Tool evaluation" notebook (Claude Cookbook, September 10, 2025) that runs a tool requested by `claude-sonnet-4-6`:

```python
tool_use = next(block for block in response.content if block.type == "tool_use")
tool_name = tool_use.name

tool_start_ts = time.time()
try:
    tool_response = eval(f"{tool_name}(**tool_use.input)")
except Exception as e:
    tool_response = f"Error executing tool {tool_name}: {str(e)}\n"
    tool_response += traceback.format_exc()
tool_duration = time.time() - tool_start_ts
```

**Replace `eval` before production use.** The call builds a function invocation from the tool's name, and the notebook's own comment limits it to demonstration purposes. A safer dispatch mechanism, such as a dictionary of functions, belongs in production code. With a dictionary of your own named `tool_functions` that maps names to functions, the line becomes:

```python
tool_response = tool_functions[tool_name](**tool_use.input)
```

**Note how errors travel.** An exception in a tool does not end the run. The loop turns it into a string that starts with `Error executing tool`, names the tool and the error, and ends with the traceback. The model receives that string as the tool's result.

**Note which block is handled.** `next(...)` selects the first content block whose type is `"tool_use"`. Its `id` links the output to the request in the message that goes back, which has the `user` role:

```python
{
    "role": "user",
    "content": [
        {"type": "tool_result", "tool_use_id": tool_use.id, "content": tool_response}
    ],
}
```

**Timing covers failures too.** The duration is computed after the `try` block, then added to that tool's `durations` list while its `count` goes up by one.